**To stop Claude from working in a Slack channel, I just delete the channel from Claude Tag through the API, right?**

No, that can backfire. A channel removed with the Claude Tag API (beta, Claude Enterprise plan) falls back to its workspace's settings, and those settings can turn Claude on there again. Removal also deletes the channel's Claude Tag data permanently. To keep Claude out, leave the channel set up and change `enabled` to `false`:

```bash
curl -X POST \
  "https://api.anthropic.com/v1/organizations/claude_tag/slack_channels/$CHANNEL_ID" \
  -H "content-type: application/json" \
  -H "x-api-key: $ANTHROPIC_API_KEY" \
  -H "anthropic-version: 2026-10-21" \
  -H "anthropic-beta: experimental-claude-tag-2026-10-21" \
  -d '{"settings": {"enabled": false}}'
```

`CHANNEL_ID` is the channel's `id`, which starts with `slch_`. One exception: a channel shared across Enterprise Grid workspaces needs other controls to keep Claude out.